**How long does the Claude Academy course for scientists take, and will I get a certificate or badge at the end?**

"AI Fluency for Scientists" on Claude Academy is currently marked as beta, and it runs to 40 lessons totalling about 3 hours. It does not award a completion badge, so don't plan on having one to show afterward. The lessons are short, between 2 and 7 minutes each, which makes it practical to fit a few between other tasks. Expect to spend most of that time working rather than reading, since the majority of lessons are hands-on exercises that you carry out in Claude itself.